A marketing manager tells the help desk that none of her old chats came over, although IT announced the move of Claude Desktop from the cloud provider to Claude Enterprise. She saw no error message and has no screenshot to send.

Claude Desktop displays nothing on screen when nothing migrates, so the technician reads the app's `main.log`, which usually gives the reason. Causes to check include:

- `importThirdPartyHistoryIntoOrgUUID`, the key that turns the migration on, didn't arrive as a device policy.
- She signed in to a different organization.
- Claude opened with the cloud provider and never asked for a Claude Enterprise sign-in. If IT removed the cloud provider keys, such as those starting with `inference` or `bootstrap`, one is still set. If IT kept them so that users can switch, she hasn't clicked **Or sign in with Claude.ai** yet.